Cleaning up old environment variables on a choir-rehearsal planner, a developer deletes both Claude-related entries to see which ones matter. The app's SDK client for Claude Models on Google Cloud (Anthropic managed), which is in beta, still finds a project but raises an error about the workspace.

The two settings resolve differently. For the project ID, the client checks in order:

1. `ANTHROPIC_GOOGLE_CLOUD_PROJECT`
2. `GOOGLE_CLOUD_PROJECT`
3. The project reported by Application Default Credentials, only when the credential type carries one

The workspace ID has no such fallback. Without it the client raises an error, unless the base URL is set or the call targets an organization-level route, a user profile route or a route under `/v1/compliance/`. The planner sends Messages requests, so the developer restores the variable:

```bash
export ANTHROPIC_GOOGLE_CLOUD_WORKSPACE_ID="wrkspc_01AbCdEf23GhIj"
```